**Q: If Claude wants to promote a draft memory file to its final name, does it have to read it, create a copy and delete the original?**

One call does it. The Claude API memory tool has a `rename` command that renames or moves a file or a directory:

```json
{"command": "rename", "old_path": "/memories/draft.txt", "new_path": "/memories/final.txt"}
```

Your handler, the application code that runs memory operations, performs the move. The recommended reply is `"Successfully renamed {old_path} to {new_path}"`.

Two calls should be refused. When something already exists at `new_path`, return an error and do not overwrite it. When `old_path` is the `/memories` root, reject the request, since the tool description tells Claude that it cannot rename that directory.